An HR coordinator has Claude working through a benefits vendor's portal. She wants to be sure it won't pull down a file or type sensitive details into a form without her seeing it first.

She uses Claude in Chrome on a Team plan, in the side panel that runs as a Claude Cowork session, with the permission mode set to "Manually approve" through the drop-down menu on the chat input. In that setup Claude asks for approval before each action, and it still checks with her before sensitive actions like downloading a file or entering sensitive information into a page. When such a request appears, she reviews it and allows or denies it.

Some actions are blocked regardless of permission mode, so switching to "Automatically approve" or "Skip all approvals" won't unlock them.